**Why a request goes through after one group's shared budget runs out**

A developer in both `eng-platform` and `eng-all` can keep working through a Claude apps gateway after one of those groups exhausts its shared monthly limit, provided the other has not. Each request is charged to the earliest budget in the order that still has spend under its limit, and refusal comes once all of them are exhausted. This is how the gateway handles a developer covered by more than one pooled budget, its term for a group-wide monthly limit.